In design reviews, Marcus is known for sharp comments such as "this checkout screen feels cluttered and the eye has nowhere to land." His teammates know what to do with that. When he pastes the same comment into an AI tool, the revision misses the point.

The Claude Academy course "AI Fluency for Builders" explains why in its lesson "Discernment for user experience". A good critique, the kind given to a colleague, and an actionable description that AI can execute are different artifacts. Builders need to learn to translate between them. Marcus can keep his critique as the diagnosis and then rewrite it as a precise description: show the order total first, place the payment button directly beneath it, and move the promotional text below both.